Suppose a script attaches a Claude Tag Bundle to a Slack channel and later sends the same request again while the attachment is still in place. The second call gets back the existing Bundle Target, meaning the record of that Bundle's attachment to that channel. Workspaces are treated the same way. This is how the Claude API's beta Attach Bundle endpoint (`POST /v1/organizations/claude_tag/bundles/{bundle_id}/targets`) responds to a target that is already attached.